Getting the Compliance API switched on means sending the request to the right role. A developer whose Claude Console organization has no parent, and is therefore standalone, asks an organization admin, who can enable it if the organization is eligible. A developer whose company is under Centralized Management goes higher and asks a parent organization owner.